A solo in-house lawyer at a publishing house sends many stern letters, and most never become real disputes. After each one she has to decide whether it deserves ongoing tracking or can simply be filed.

The `/demand-draft` skill in Anthropic's litigation-legal plugin (claude-for-legal GitHub repository) ends its `checklist.md` with a materiality call for this decision:

```markdown
**Heuristic says:** [material / immaterial]
**Reason:** [demand type / exposure / counterparty type]
**Your call:** [material → create matter] [immaterial → demand-letters record only]
```

The heuristic is the skill's rule of thumb, and it only offers a default. Her call is the record. If she marks the demand material, it goes to `/litigation-legal:matter-intake` with `source: demand-letter` pre-populated from the demand's intake. If she marks it immaterial, it stays as a demand-letters record only.